**A budget priority list that the Claude apps gateway ignores**

If a Claude apps gateway logs a boot warning and disregards your ranking of pooled budgets (group-wide monthly limits), check whether `pooled_conflict_rule` is set to `priority_list`, since the ranking has no effect otherwise. The dependency runs both ways, because that rule needs the ranking to be present. A valid ranking has at most 50 group names, no repeats, and the identity provider's own spelling. It is written in `gateway.yaml` as `admin.pooled_priority_order`, available on v2.1.319 or later.

```yaml
admin:
  # Try eng-platform's pooled budget first, then eng-all's, then any other group's.
  pooled_conflict_rule: priority_list
  pooled_priority_order: [eng-platform, eng-all]
```